Printing the `anthropic` Python SDK's OpenTelemetry spans (beta) locally does not require an observability backend. Keep them in memory, read them after a Claude request finishes, and empty the buffer so the next batch starts clean. One tracer provider accepts several span processors, so local inspection and OTLP export can run side by side. The pairing for the local half is `SimpleSpanProcessor` around an `InMemorySpanExporter`.

```python
provider = TracerProvider(resource=Resource.create({"service.name": "otel-cookbook"}))
memory_exporter = InMemorySpanExporter()
provider.add_span_processor(SimpleSpanProcessor(memory_exporter))
provider.add_span_processor(BatchSpanProcessor(OTLPSpanExporter()))
trace.set_tracer_provider(provider)

# after sending a request
for span in memory_exporter.get_finished_spans():
    print(span.name, span.attributes)
memory_exporter.clear()
```